# Index by family: models that support skills in Claude Managed Agents

Skills give an agent in Claude Managed Agents domain expertise in the form of files. The feature is in beta under the header `managed-agents-2026-04-01`. This index groups the supported model IDs by family name, so that you can look up the family you already use and see which versions qualify.

**Fable:** `claude-fable-5-2`, `claude-fable-5-1`, `claude-fable-5`

**Mythos:** `claude-mythos-5-2`, `claude-mythos-5-1`, `claude-mythos-5`, `claude-mythos-preview`

**Opus**
- Generation 5: `claude-opus-5-6`, `claude-opus-5-5`, `claude-opus-5`
- Generation 4: `claude-opus-4-8`, `claude-opus-4-7`, `claude-opus-4-6`, `claude-opus-4-5-20251101`

**Sonnet**
- Generation 5: `claude-sonnet-5-6`, `claude-sonnet-5-5`, `claude-sonnet-5`
- Generation 4: `claude-sonnet-4-6`

**Haiku**
- Generation 5: `claude-haiku-5-5`
- Generation 4: `claude-haiku-4-5-20251001`

Two of these IDs end in a date: `claude-opus-4-5-20251101` and `claude-haiku-4-5-20251001`. Opus has the most entries, with seven, and Haiku has the fewest, with two. The index holds twenty IDs in total.

**Platforms.** Beta status applies on each of the four platforms that offer the feature: the Claude API, Amazon Bedrock, Claude Platform on AWS, and Claude Models on Google Cloud (Anthropic managed).

**Data retention.** The feature is not eligible for zero data retention (ZDR). The single exception is self-hosted Managed Agents under Legacy ZDR. Sessions are stateful resources, and a session's transcript persists until you delete it.